**Accounting for donor and technology as well as batch in scVI**

A single-cell RNA-seq dataset may vary by donor and by technology on top of its batch assignment. For that case, the scvi-tools skill in Anthropic's bio-research plugin (knowledge-work-plugins repository) keeps `batch_key="batch"` and the raw counts in `layer="counts"`, and adds the extra categorical variables when the data is registered with scVI. The variables are listed in the `categorical_covariate_keys` argument of `scvi.model.SCVI.setup_anndata`.

```python
# Include additional covariates beyond batch
scvi.model.SCVI.setup_anndata(adata, layer="counts", batch_key="batch",
                              categorical_covariate_keys=["donor", "technology"])
```